# Practice problems: interpreting Claude coding-benchmark costs

All problems use Anthropic's 478-problem subset of SWE-bench Pro, with costs priced as a customer is billed. Subset scores are not comparable to the public leaderboard. Effort is the per-request level that trades cost for intelligence. The $100 and $1.00 starting amounts are hypothetical.

**1.** A batch of tasks on Claude Sonnet 5.5 at `high` costs $100 in tokens with prompt caching. If it behaved like the benchmark, what would it cost uncached?

*Answer:* About $310. Re-priced from recorded token counts, the uncached cost is 3.1 times the metered cost with cache reads at $0.10 USD per million tokens. At `medium` the multiple is 2.4. At the launch cache-read price of $0.20 USD, the `high` multiple is 2.8.

**2.** Suppose Claude Opus 4.7 costs $1.00 per solved task. What would Claude Opus 4.8 cost, and does accuracy change?

*Answer:* About $0.86. Opus 4.8 was 14% cheaper per solved task and solved the same share. Each figure rests on one run at shipped defaults.

**3.** A team on Claude Opus 4.8 at its default effort wants better results and a smaller bill. Which configuration achieved both?

*Answer:* Claude Opus 5 at `low`, measured in one run. It beat the Opus 4.8 default at about 30% of the cost per solved task.

**4.** What does moving from Claude Sonnet 5.5 to Claude Opus 5.5 buy if both stay at their defaults?

*Answer:* About 5 percentage points more solved tasks for roughly double the cost. The defaults are `high` for Sonnet 5.5 and `medium` for Opus 5.5, and at that setting Opus 5.5 did slightly more work per task.